Six months after launch, a grant-writing service on the Claude API hits two events that nobody owns. A nonprofit customer has merged with another and changed its name, and Anthropic has restricted the traffic of a different customer. The original integration only ever created records and never revisited them.

Those records are user profiles: one for each end customer (here, each nonprofit using Claude through the service), with an ID sent on every request for that customer. They need management after setup, and the team has met both typical triggers. One is a change in an end customer's details. The other is Anthropic restricting or banning one of the service's user profiles, which is how a restriction can fall on one profile instead of the whole organization. The guidance titled "Manage user profiles" covers both cases.